A proxy that exits with `cannot unmarshal !!seq into map[string]string` in a Claude Platform MCP tunnel (research preview) has found a YAML list where it expects a map of names to addresses. Rewrite the entries so that each name is a key and each upstream URL is its value, as in this example:

```yaml
routes:
  mcp: http://your-mcp-server:8080
  auth: http://your-auth-server:8080
```

The config key at fault is `routes`.